Instance A is waiting, but instance B has the data. That mismatch could occur in load-balanced Model Context Protocol (MCP) deployments when instance A took a tool call, sent an elicitation request for more information over an SSE stream, and held memory while waiting. The load balancer chose an instance for the client's reply independently, so the reply might go to B, and getting it to A demanded server-side statefulness. This difficulty motivated Multi Round-Trip Requests, the proposal SEP-2322 created on 2026-02-03.